A protein engineer is rating how risky each part of her plan is and realizes her numbers are mostly gut feeling. She wants published evidence behind them, and she isn't sure her schedule is believable.

Phase 3 (Risk Analysis) of the complete workflow in the scientific-problem-selection skill, from Anthropic's Bio-Research plugin, includes a literature search for this purpose, called Literature Integration Point 2. It has four tasks. It searches for technical precedents, asking whether the method has worked before. It finds biological evidence, meaning what is already known about her system. It identifies benchmarks such as success rates and effect sizes. Finally, it assesses whether the timeline is realistic.

The first two tasks match the phase's sorting of assumptions into technical and biological, and the phase's deliverables include a revised timeline with decision points.